**How many tool configurations a Bedrock agent can have**

An agent created with Claude Managed Agents on Amazon Bedrock can be given up to 256 tool configurations. They all go into one list in the body of the beta Create Agent call, `POST /anthropic/v1/agents`. The list is not required, and a null value in its place counts as a list with no entries. The body parameter that carries this list is named `tools`.